A translator who has worked on a Linux laptop for years keeps hearing that colleagues on Macs and Windows machines have an app for Claude, and she wants to know whether her system has caught up, and since when.

It has, in beta form. On June 30, 2026, Anthropic announced that Claude Desktop, its desktop app for Claude, was available on Linux as a beta release. The announcement described one app holding three things: chat, Claude Cowork, and Claude Code. She therefore gets all three from a single installation. The beta targets Ubuntu and Debian, so she should check that her laptop runs one of them. If it does, she adds Anthropic's apt repository and runs:

```
sudo apt install claude-desktop
```